Provisioning an M5Stack device that is fresh or unknown means detecting it, identifying it, flashing it and installing apps, with reboots to wait for, a MAC to capture and progress to report along the way. In the m5-onboard skill (cwc-makers plugin), one command is the default path for all of this:

```
python3 scripts/onboard.py --apps buddy
```

Running the sub-scripts separately is reserved for cases where the user wants only a partial run. Otherwise the skill favors the orchestrator that sequences them, `scripts/onboard.py`.